**Allow/Deny: human approval in the spreadsheet analyst**

Allow and Deny are the two choices that the assistant-ui quickstart puts in front of the user for each bash command. The gate renders inline in the chat, and it appears before the command runs. The quickstart is a spreadsheet analyst on Claude Managed Agents (beta), where bash commands execute inside the session's sandbox, and it serves as a working example of a person approving commands. Its directory is `managed-agents/assistant-ui` in `anthropics/claude-quickstarts`.